Analysis-heavy tasks and sensitivity to latency point to different starting models for commerce agents. Business-facing merchant agents do the heavier analysis, so Opus is the suggested first candidate when sweeping an eval suite across models. Latency counts for more with consumer agents, and Sonnet is suggested there. Whether Opus 5's lift on cart-driving tasks is worth the cost difference over Sonnet varies from case to case: sometimes it is and sometimes it isn't. These recommendations appear in Anthropic's "A guide to the anatomy of effective commerce agents," dated September 2, 2026.